Opening with the deal breakers, giving up nice-to-have points to win strong preferences, and refusing to yield on a must-have unless the matter has been escalated is one way to sequence a contract negotiation. In tier terms, Tier 1 (Must-Have) leads, Tier 3 (Nice-to-Have) is traded for Tier 2 (Should-Have), and Tier 1 is never conceded without escalation. This is the negotiation strategy prescribed by `/review-contract`, a skill in the Legal plugin of Anthropic's knowledge-work-plugins repository.